**Q: Setting up the Slack × Claude Managed Agents quickstart, and `chat.postMessage` fails with `invalid_auth`. My token starts with `xapp-`. What's wrong?**

A: That is the wrong one of Slack's two tokens. An `xapp-` token is the App-Level Token, found under Basic Information → App-Level Tokens, and it serves only the Socket Mode WebSocket. Using it with `chat.postMessage` fails with `invalid_auth`. You need the Bot User OAuth Token, which has the prefix `xoxb-` and appears on the OAuth & Permissions page. If you don't see it there, it may not exist yet: the `xoxb-` token exists only after you have added at least one bot scope and also clicked Install/Reinstall to Workspace.